Tomás runs operations at a tutoring company. He tells Claude he wants two things from Zoom: an assistant that staff can ask for help, and a job that runs the same way every night. He doesn't know where the design should begin. In the partner-built Zoom plugin from anthropics/knowledge-work-plugins, the design-mcp-workflow skill opens with a classification. Its first step reads: "Decide whether the problem is agentic tooling, deterministic automation, or both." Agentic tooling is the side where Claude or another MCP-capable client works with Zoom via tool calls, and deterministic automation is the side handled by API code. The decision comes first because the following steps route MCP-only and hybrid tasks to different references. Tomás's request has a piece of each kind, which points to the third answer, "both."